The dsar-response skill, which drafts replies to data subject requests in Anthropic's claude-for-legal privacy-legal plugin, treats a deletion request combined with a litigation hold on the same individual's data as a conflict. Its wording among the escalation triggers is "deletion request + lit hold = conflict, lawyer decides." The request is escalated per the escalation table in the plugin's CLAUDE.md, and the decision rests with a lawyer.